**Reference Card: Memory Store Operations, Active and Archived**

In Claude Managed Agents, a memory store holds small text files, called memories, that persist across sessions. The feature is a public beta. The Python SDK exposes it under `client.beta.memory_stores.*` and attaches the `agent-memory-2026-07-22` header to those calls without any extra code. When that namespace is absent, install the latest SDK release.

**Store-level methods beyond `create`:** `retrieve`, `update`, `list`, `delete` and `archive`.

**Filters for `list`:** `include_archived`, plus `created_at_gte` and `created_at_lte` for bounding the creation time.

| Action | Active store | Archived store |
| --- | --- | --- |
| Attach to a new session | Yes | No |
| Update the store | Yes | No |
| Create a memory | Yes | No |
| Update a memory | Yes | No |
| Read memories through the API | Yes | Yes |
| Delete memories through the API | Yes | Yes |
| Redact past versions | Yes | Yes |
| Delete the store | Yes | Yes |

No unarchive operation exists, so a store never moves from the right column back to the left. Any final edit to the store or its memories has to happen before `archive` is called.

The row about versions refers to memory versions (`memver_...`), the immutable snapshots recorded for each mutation to a memory. They supply an audit trail of changes and make it possible to roll back to a point in time or to redact one. Redaction remains available after archiving, which means that unwanted text in a past version can still be dealt with once the store has stopped accepting new content.